Priya maintains a chat bot whose message templates contain literal text like `:heart:`. Whenever she types such a token into a Claude Code prompt to discuss it, the text turns into ❤️, and half-typed names bring up a popup she never wanted.

What she is seeing is Claude Code's emoji shortcode feature, which replaces a complete shortcode at the closing colon and offers suggestions after a colon and two characters. The `emojiCompletionEnabled` setting controls it. Setting it to `false` in `settings.json` turns the feature off:

```json
{
  "emojiCompletionEnabled": false
}
```

This one value covers both behaviors. The suggestion popup stops opening and the inline replacement stops too, so the `:heart:` that Priya types stays as plain text in the prompt input.